Which cutoff applies to a Sonnet 4.6 user depends on the product. For chat and Claude Cowork on Free, Pro, Max, and Ultra plans, the cutoff was December 8, 2026. For Claude Code on Pro, Max, and Ultra plans, it was December 17, 2026. These were the two dates on which Anthropic removed Claude Sonnet 4.6, first from the Claude model selector and then from the Claude Code model list. Team plans, Enterprise plans, and the API had no such cutoff in this change.